Before rolling anything out to the newsroom, Adaeze wants to see a budget figure appear above the message box on one spare Linux machine. She needs the test program installed with ownership that the app accepts.

In Claude Desktop on third-party (3P), version 4.4212.0 or later, that text is the status line. On macOS and Linux its program must be owned by root, along with every parent folder, with no write access for group or others. Adaeze saves the sample program as `status-line` and runs:

```bash
sudo mkdir -p /opt/example/bin
sudo cp status-line /opt/example/bin/status-line
echo "410 500" | sudo tee /opt/example/budget.txt
sudo chown -R 0:0 /opt/example
sudo chmod 755 /opt/example /opt/example/bin /opt/example/bin/status-line
sudo chmod 644 /opt/example/budget.txt
```

The `chown` command gives root ownership, and mode `755` leaves write access with root alone. She then sets the `command` field of the `sessionStatusLine` key to `/opt/example/bin/status-line`.